**For the task audit in the AI Fluency for Small Businesses course, do I have to catalogue everything my business does over the year? That sounds enormous.**

No, the audit is much smaller than that. In this Claude Academy course, the first part of the "Mapping automation opportunities" exercise asks you to think about your past week of work and list 5–10 tasks that felt repetitive or time-consuming. The examples it offers are everyday ones: responding to customer inquiries, updating social media, generating invoices, following up with leads and compiling reports. That short list is what you later sort by how appropriate each task is for AI, before choosing one to automate.